`allow_package_managers: true` in a Claude Managed Agents (beta) cloud environment with `limited` networking makes these package hosts reachable, from a list that Anthropic maintains and can change:

- Node.js: `registry.npmjs.org`, `registry.yarnpkg.com`, `nodejs.org`
- Python: `pypi.org`, `files.pythonhosted.org`
- Rust: `crates.io`, `index.crates.io`, `static.crates.io`, `static.rust-lang.org`
- Go: `proxy.golang.org`, `sum.golang.org`
- Java: `repo1.maven.org`, `repo.maven.apache.org`, `services.gradle.org`, `plugins.gradle.org`, `plugins-artifacts.gradle.org`
- Ruby: `rubygems.org`, `index.rubygems.org`
- PHP: `packagist.org`, `repo.packagist.org`
- Ubuntu (apt): `archive.ubuntu.com`, `security.ubuntu.com`, `ppa.launchpad.net`